**Q: If one of my texts is too long for the Voyage model, does it get silently cut off or does the call fail?**

It depends on the `truncation` argument, which the embeddings guide in Anthropic's Claude Cookbooks documents for both Voyage AI's Python `embed()` method and its HTTP API. With `True`, over-length texts are truncated to fit within the context length before the embedding model vectorizes them. With `False`, an error is raised if any given text exceeds the context length. Leaving it unspecified gives the default, `None`, which falls between the two: Voyage truncates a text that slightly exceeds the context window length, and raises an error if the text significantly exceeds it.